Dmitri's team reaches Amazon Bedrock through a VPC endpoint, entered as a base URL in their third-party (3P) deployment of Claude Desktop. Developers complained about long pauses, and Claude Code's experimental features were off for them, although they were on for a sister team with no base URL.

Claude Desktop v19.56994.1 (2026-12-22) closed that gap. For Amazon Bedrock and Vertex AI with a base URL at Amazon's or Google's own host, such as a VPC endpoint, it turned on Claude Code's tool search and other experimental betas, as without a base URL. On Bedrock, this also shortens long pauses.

Updating the app is the step Dmitri needs, since his endpoint is at Amazon's own host. An administrator who doesn't want these betas sets `toolSearchEnabled` to `false`, which turns them off.